**Q: If we create a fresh internal org instead of linking our old one, is it easier to detach? And who runs the portal afterward?**

I'd pick whichever option leaves us an exit.

**A:** Neither option has one. For Enterprise Frontier Safeguards (EFS, in beta), the link between your internal organization (the one for staff use of Claude) and the organization that carries your customers' traffic is permanent, whether you create a new internal organization or link an existing one.

As for control: after linking, changes in the Verification Portal can be made only by a person who is an admin of all the linked organizations. Someone who administers just one of them doesn't qualify.